**Q: My token script for our Claude Desktop on 3P plugin marketplace asks for a password, and I figured it only runs once at setup. Is that fine?**

It isn't. Claude Desktop runs the executable set in the marketplace entry's `credentialHelper` at every fetch and every update check, as the signed-in OS user. The helper can't prompt, and it has to exit with code `0` within 30 seconds, so remove the password question.

Make it fast too: a new session waits just 5 seconds for an update check. When a helper run fails, users stay on the marketplace version that they already have.